A backend engineer at a ticketing company wants a checklist for one case: Claude asks his MCP server for a fan's purchased tickets, and the fan hasn't logged in.

Lazy authentication, which postpones OAuth sign-in on a Claude connector until a protected tool is called, defines the steps. When a request is a `tools/call` for a protected tool and carries no valid bearer token, the server should:

1. Respond with HTTP status `401`.
2. Set a `WWW-Authenticate: Bearer` header whose `resource_metadata` parameter points at its protected resource metadata document, the JSON that lists the authorization server issuing tokens.
3. Optionally add a `scope` parameter naming the minimum scopes the protected tools need.
4. Return from the handler before calling the MCP SDK.

His server uses stateful Streamable HTTP sessions, and the rule still holds: the check stays before `transport.handleRequest`.